`joinSession(context)`, `getSessionInfo()` and `leaveSession(end)` are the session methods of `IZoomVideoSDK`, the singleton entry point of the Zoom Video SDK for Windows. The first joins a session and gives back an `IZoomVideoSDKSession*`. The second returns a pointer of the same type for the current session. The third leaves or ends the session and returns `ZoomVideoSDKErrors`. These signatures appear in the Windows API reference of the Zoom plugin in Anthropic's knowledge-work-plugins repository.

```cpp
IZoomVideoSDKSession* joined = sdk->joinSession(context);
IZoomVideoSDKSession* session = sdk->getSessionInfo();
ZoomVideoSDKErrors err = sdk->leaveSession(end);
```